Expensify is read-only search in the month-end-prep skill of Anthropic's Small Business plugin. It reports expenses, reports, receipts and approval states, and it changes nothing. Its has-receipt filter surfaces the substantiation gap, meaning expenses with no receipt attached. The skill's example, "USD 2,140 across 17 expenses with no receipt attached", is described as a close-packet line an accountant will actually use.